Knowing the actual cause of a GitHub failure became easier in Claude Code 2.1.273. A sign-in, SAML or rate limit problem that makes `gh pr view` fail is surfaced as the error gh itself produced, replacing a generic exit-code line. A failure to set up GitHub webhook delivery for a pull request comes with its reason, such as a missing linked GitHub account, replacing a generic warning. Both improvements belong to the `/autofix-pr` command.